Within one week, a chess-coaching platform gets two kinds of sign-in failure on its OAuth app, and both trace back to one setting. Signing in with Claude is in beta, and **Who can link** on the app's **Settings** tab in the Claude Console controls who can use it.

In the first case, a new tester can't sign in while **Who can link** reads **Test users only**. The fix is to add the tester's email address to the app's **Test users** list.

In the second, **Who can link** is limited to the company's organization. A coach outside that Claude Console organization sees "Can't sign in to" followed by the app's name on Claude's approval page. The fix is to open the app to other people. If Anthropic hasn't approved the app, only test users can sign in until it does, so other members lose sign-in.